**Reloading fraud-skill reference tables without downloading again**

After changing a column spec or a `read_csv` option in the anthropics/healthcare fraud-detection skill, a developer does not have to download and unzip the reference files a second time. The files already in the cache can be passed through preprocess and ingest again, with fetch and unzip left out. `fetch-reference.js`, the skill's reference-data loader, does this when given the `--ingest-only` flag.